Clearly better results at 2.5 times lower cost per pull request was the finding of the A/B tests that Doctolib ran on a set of real tasks to pick a model for its remote coding agents. The comparison was against Sonnet 5.0, which had been the agents' default until then, and the winning model was Claude Opus 5.5. Anthropic's case study reports that Doctolib then made Opus 5.5 the agents' default and favored it for high-impact tasks.